**Q: What does the Anthropic Ruby SDK do when a stream sends an event name it doesn't know? Separately, how do I tell whether an analytics report has more pages?**

Both were addressed in version 1.81.0 of the Anthropic Ruby SDK, released on 2026-10-20. That release made the client yield server-sent events with unrecognized event names, so from 1.81.0 onward your stream-handling code should be ready to receive an event whose name it does not expect.

For analytics, the same release added two fields to report pages: `has_more` and `data_refreshed_at`. Check `has_more` when paging through a report, and read `data_refreshed_at` for when the data was refreshed.